**Examining automated test results with a TestDino skill**

A team that runs Playwright or another automated suite may want an AI coding agent to look through its test runs, pull out the tests that failed or are flaky, narrow runs with filters, or debug one failing testcase against its history. The TestDino plugin in the anthropics/claude-plugins-community repository on GitHub has a skill for these four jobs. That skill is named `testdino-runs`, and its file is `testdino/skills/testdino-runs/SKILL.md`.